**Claude Code's cost and token metrics**

Two OpenTelemetry metrics carry most of the cost analysis in Kashyap Coimbatore Murali's Claude Code ROI guide: one counts dollars and the other counts tokens. Both matter because, as the guide puts it, Claude Code has variable costs based on usage patterns, which sets it apart from fixed subscription tools.

The dollar metric is `claude_code.cost.usage`. Its descriptor gives the type `COUNTER`, the unit `USD` and the description "Cost of the Claude Code session". Every data point carries three attributes, `user.id`, `session.id` and `model`. The resource attributes that accompany the metric name the service as `claude-code` through `service.name` and report a `service.version`.

The token metric is `claude_code.token.usage`. The guide describes its breakdown in three parts. Input tokens are the code a user supplies for analysis, output tokens are the code Claude generates, and model type is recorded because different models cost different amounts.

Prometheus queries refer to these measurements with underscore names. Spending is read from `claude_code_cost_usage_USD_total`, either as one total over all sessions or grouped by model:

```promql
sum(claude_code_cost_usage_USD_total)
sum(claude_code_cost_usage_USD_total) by (model)
```

Token volume is read from `claude_code_token_usage_tokens_total`:

```promql
sum(claude_code_token_usage_tokens_total) by (type)
sum(claude_code_token_usage_tokens_total) by (user_email)
```

Grouping by `type` returns four series rather than two, since cacheCreation and cacheRead appear next to input and output. Grouping by `user_email` gives each user's token total.